A monitoring engineer at an accounting firm sees one telemetry dashboard go quiet on the same day that staff mention a Claude setting looking different. She wants to learn whether organization settings were edited before she debugs her own collector.

Anthropic's Compliance API records two relevant kinds of change in `GET /v1/compliance/activities`. The organization's "Let Claude work across apps" setting produces `org_work_across_apps_enabled` when it is turned on and `org_work_across_apps_disabled` when it is turned off. An update to the Office agents OpenTelemetry monitoring export settings produces `org_office_agents_otlp_settings_updated`.

```http
GET /v1/compliance/activities?activity_types[]=org_work_across_apps_enabled&activity_types[]=org_work_across_apps_disabled&activity_types[]=org_office_agents_otlp_settings_updated
```

Cowork's OpenTelemetry export settings have a different type, `org_cowork_otlp_settings_updated`, so she adds that value if the silent dashboard receives Cowork data.